A team lead at a mobile agency is about to let a contractor copy code from Zoom's example chat-assistant apps, and she asks which examples the plugin's guidance was actually checked against.

The Zoom plugin, a partner-built Claude plugin in the anthropics/knowledge-work-plugins repository, includes a virtual-agent skill with a reference file called `samples-validation.md`. That file lists two validated repositories on GitHub:

- https://github.com/zoom/virtual-assistant-android-sample
- https://github.com/zoom/virtual-assistant-iOS-sample

One covers Android and the other covers iOS. The patterns that the file confirms, such as event gating and the native bridge contract, were drawn from these two repositories, and so were its caveats about legacy commands and naming. She can hand the contractor both URLs as the checked samples.